A conversation parked on a tool confirmation cannot be rescued in the Chat SDK × Claude Managed Agents quickstart; a new chat is required once the cause is fixed. The cause is an agent config changed to contain a custom tool or one set to `always_ask`, combined with a bridge (the layer between chat and session) that offers nowhere to approve anything. Developers can switch to `always_allow` or implement the `user.tool_confirmation` round-trip. The chat signals this state with "The agent asked for an approval this bridge doesn't handle".